**Exporting every memory's text in one listing**

*I want to dump a Claude Managed Agents memory store to a review document. Do I have to list the memories and then fetch each one individually for its text?*

You can get the text from the listing itself. For memory stores (public beta, persistent text files that agents read across sessions), `memories.list` defaults to `view="basic"`, which returns metadata only. Passing `view="full"` includes `content` in each listed item. A Python version:

```python
for m in client.beta.memory_stores.memories.list(store.id, path_prefix="/", view="full"):
    if m.type == "memory":
        print(m.path)
        print(m.content)
```

The `type` check is there because a listing can also contain `memory_prefix` entries, which are directory-like nodes with only a `path`. Leave `view` unset whenever paths, sizes and hashes are all you need.